# Code review: keys proposed for a shared Claude Code project file

A pull request adds these four keys to the repository's `.claude/settings.json`, the project-level settings file for Claude Code:

```text
sandbox.filesystem.disabled
skipDangerousModePermissionPrompt
skipAutoPermissionPrompt
spellcheck
```

**Reviewer:** Each Claude Code key has a scope, which is the set of files it can go in, and none of these four includes the project file. Comments follow, one per key.

**`sandbox.filesystem.disabled`.** This switches off the Bash sandbox's filesystem isolation and leaves its network isolation on. It is allowed in user settings (`~/.claude/settings.json`) or in managed settings that the organization deploys. Moving it to `.claude/settings.local.json` would not fix the problem, since local settings are out of scope too.

**`skipDangerousModePermissionPrompt`.** It removes the confirmation dialog shown before bypassPermissions mode. The permitted places are user, local or managed settings. If you want it for yourself on this repository, `.claude/settings.local.json` can hold it, but `.claude/settings.json` cannot.

**`skipAutoPermissionPrompt`.** The scope is user or managed, and the key does nothing in Claude Code v2.1.353 and later. Anyone on those versions can simply drop it.

**`spellcheck`.** This underlines misspelled words in the prompt input, and it relies on a spell checker that you install yourself. It goes in user or managed settings only, so a teammate who wants it should install a checker and add the key to `~/.claude/settings.json`.

**Verdict:** changes requested. Remove all four keys from the project file.